The Egnyte MCP server, according to its listing in the Claude marketplace, "enables AI agents to securely search, retrieve, and analyze content stored in any Egnyte domain." That description names three activities, namely searching, retrieving and analyzing, and it sets the scope as any Egnyte domain rather than one particular domain.